`session.status_idle` is the Claude Managed Agents event that reports a refusal. A refusal, in which a safety classifier declines a request, ends the turn and sends the session idle, and this event carries the news to your application. Code that consumes a session's events should inspect each `session.status_idle` event for signs that the turn was refused.